**Troubleshooting: a Sign in with Claude refresh that used to work returns `invalid_grant`**

*Applies to:* apps that use Sign in with Claude (beta) and store refresh tokens for users who approved offline access, the permission that lets an app keep its access after sign-in.

*Symptom:* Refreshing a user's tokens succeeded earlier, and now the request fails with `invalid_grant`.

*Possible causes:*

1. The user unlinked your app on claude.ai. This ends the sign-in connection, the lasting link between your app and their Claude account, and the refresh token stops working at once.
2. The user clicked **Log out of all devices** on claude.ai.
3. The refresh token has expired.
4. The refresh token was replaced. For example, a later sign-in with offline access ends the earlier tokens, so only the user's newest refresh token should be stored.

All four cases produce the same error code. Seeing `invalid_grant` therefore doesn't prove that the user chose to disconnect your app, and a log line or support reply that says "user unlinked" may be wrong.

*Fix:* You don't need to identify the cause first. Treat the user as signed out, then send them to sign in with Claude again with offline access.

*Caution for per-device tokens:* If your app keeps tokens on each device, let the user start the new sign-in. A sign-in with offline access ends the user's tokens on their other devices, so an automatic one can leave a phone or second laptop holding a refresh token that no longer works.